Anthropic's customer story on TELUS, a Canadian communications technology company that uses Claude, reported results in both time and money. Each AI interaction saved 40 minutes because work was completed faster, and the total saved to date exceeded 500,000 hours. The story also listed 47 large-scale generative AI (GenAI) solutions at TELUS, which had driven over $90 million in benefits to date.